Kwabena added event notifications to his build server's MCP interface, connected the MCP Inspector web client, and found no tab for them. Tools and Resources are there, and he wonders whether his install is broken.

The tab he is looking for is Events, which inspects a server's Events extension, identified as `io.modelcontextprotocol/events`. It is conditional on two things. The connection must be modern-era, and the server must declare the extension. The Inspector distinguishes legacy-era from modern-era connections, and its client never sends `events/*` requests on a legacy one, so the tab stays hidden there even when the server implements events.

Kwabena should check that his server declares `io.modelcontextprotocol/events` and that the Inspector's connection to it is modern-era. With both conditions met, the Events tab appears.